Marcus keeps careful notes on every household he advises, and he wonders whether an assistant linked to his client records might change them while he is busy with something else.

In Anthropic's Claude for Financial Advisors plugin for Claude Cowork, the advisor must explicitly approve any action that writes back to an external system. The README's examples are updates to the CRM, the system that holds client records, and client drafts. Every write to a client system pauses until the advisor approves it. Marcus would therefore review a proposed note or update first and decide whether it goes through.

One limit matters for his decision. The plugin's skills are instructions, not code, and the README states that advisor approval before any write is enforced by the model following that instruction, not by the runtime.